To see which Realize campaigns exist and look into their creatives or items from inside Claude, a user of the Realize Plugin turns to the component called campaigns. There is a precondition in the plugin's marketplace listing on claude.com: an `account_id` must already be resolved, which the accounts component handles, and only then is campaigns put to use for listing and inspection.